# Decision guide: which oversight tools fit your Claude for M365 deployment?

Administrators who roll out Claude for Excel, PowerPoint, Word and Outlook, together called Claude for M365, can review the security architecture for their deployment mode. They can also link audit logs, usage analytics and spend tracking to existing enterprise tooling. Three questions show which tools apply.

**How do requests reach Claude?**
If your users sign in with their Claude accounts and requests go directly to Claude, you are in Anthropic first-party mode. If requests pass through Amazon Bedrock, Google Cloud Vertex AI, Microsoft Foundry or an LLM gateway, you are in third-party platform mode.

**Where will you read usage and spend?**
With direct Claude account sign-in, use the product's usage analytics and spend tracking. These are the Claude Enterprise Analytics API, which offers per-user, per-surface and per-organization aggregates, and the CSV exports of Team and Enterprise plan usage from the usage analytics dashboard in the admin console. With a third-party platform, those features do not apply. Look to your cloud provider's billing console and your gateway's logging for usage and spend.

**How is your audit collector delivered?**
Audit data leaves the add-in through a custom OpenTelemetry collector endpoint. When an administrator-managed settings document delivers that collector, the document controls the content: the collector receives only the content categories that the document selects. The settings document that Claude for Government delivers is one example. If your collector arrives this way, check that the document selects each category you expect to audit, since an unselected category does not reach the collector.